**"Do I have to parse the body myself for undocumented fields?"**

A developer writes: I assumed the Anthropic Java SDK throws away anything in a Claude API response that isn't documented, so I was about to add my own JSON parser.

The reply: skip the parser. Call `_additionalProperties()` on the response to get the undocumented properties as a map from property name to `JsonValue`, then look up the key you want. `JsonValue` is the SDK's class for a JSON value and lives in `com.anthropic.core`.

```java
import com.anthropic.core.JsonValue;
import java.util.Map;

Map<String, JsonValue> additionalProperties = client
    .messages()
    .create(params)
    ._additionalProperties();

JsonValue secretPropertyValue = additionalProperties.get("secretProperty");
```

Replace `"secretProperty"` with the name of the property you are after.